An application running `claude-haiku-4-5-20251001`, `claude-sonnet-4-6`, or `claude-fable-5-2` can have Claude search its tool catalog and load definitions only when needed. Support covers Claude 4.5 and later models, and it applies equally whether Claude searches with regex patterns or with natural language queries. Those two search styles are the regex and BM25 variants of Claude Platform's tool search tool.